`crm_search` serves as an example of an MCP server tool in an Inference hooks tool call frame (Claude Enterprise only). Its `tool_use` block pairs the call's `id`, `tool_name`, and `input` arguments with `tool_info`, which marks the tool as third-party, groups it under `crm`, and gives an origin that Anthropic connects to itself.

```json
{
  "type": "tool_use",
  "id": "toolu_01GhIjKlMnOpQrStUvWxYzAb",
  "tool_name": "crm_search",
  "input": {
    "query": "accounts renewing in Q4"
  },
  "tool_info": {
    "type": "third_party",
    "toolset_name": "crm",
    "origin": "https://mcp.crm.example.com",
    "verified_origin": true
  }
}
```